**I've always read `request-id` from the response headers when a Claude API call fails. Someone said it moved into the JSON body. Is my code broken?**

Your code still has a header to read, because the ID was added to the body and not moved there. As of August 19, 2025, request IDs were included directly in error response bodies alongside the existing `request-id` header. A failed call therefore carried its request ID in two places. You can keep reading the header, or you can take the ID from the error body if that is simpler in your handler. The "Error shapes" documentation describes the body format.